A video-editing assistant starts slow render jobs and keeps chatting while they run. When the developer tries to condense the conversation, the API answers 400. Waiting for the render to finish and retrying the same history gives the same error.

The assistant uses async tools, where a `tool_result` block can have `status: "running"`. On-demand compaction, the Claude API beta (`compact-2026-09-04`) triggered by the `compaction` parameter, refuses any request whose `messages` contain such a block.

Waiting doesn't help because the rule depends on what the request contains. Even after the tool has finished, the 400 applies for as long as the block marked `"running"` stays in `messages`. Before sending `"compaction": {"type": "summarize"}`, the editing app should check the messages it is about to send, since the request gets this error whenever one of those blocks is present.